**Q: Opened a session in the Claude Console after a few months away and it looks totally different. Where do I find what the session cost and which tools it used?**

Look in the Inspector panel. The Console's session viewer was redesigned on August 19, 2026, and the Inspector was one of three new pieces. It held session details and cost, raw events, per-tool statistics, mounted resources, and per-thread activity, so both of your questions are answered there.

The other two pieces were a timeline minimap and a transcript grouped by model request. Use the transcript to follow the session one model request at a time, and switch to the Inspector's raw events when you need the underlying event data.